**What to build for your own Claude-operated desktop**

A startup wants Claude to run video-editing software on its own infrastructure and return finished clips. The founder asks for a list of the pieces the team has to supply.

Claude's computer use tool is client-side: the application runs every action in an environment it controls. A custom setup needs four parts:

* A virtualized or containerized environment suitable for computer use with Claude.
* Code that implements the tool's actions, such as screenshots and clicks.
* An agent loop that talks to the Claude API and runs the `tool_use` results through those implementations.
* An API or UI through which a user's input starts the loop.

The team can study a complete example first. The reference implementation, `computer-use-demo` in the `anthropics/claude-quickstarts` GitHub repository, includes every component needed to have Claude use a computer. It is meant as a starting point, and teams can build their own environment to suit their needs.